Running a pub quiz means checking forty answers a week, and one quizmaster has started asking Claude. He notices that replies arrive without any search and assumes a reference work must be built in.

What he is seeing is parametric memory, the built-in knowledge of a language model such as Claude. The name comes from where it lives: in the model's weights, also called parameters. Nobody set out to compile an encyclopedia there. The facts a model can recite emerged as a side-effect of learning to predict text.

That origin explains the limits. Parametric memory handles some things better than others, so a fact recalled from it is not always correct. The quizmaster should judge each recalled answer for himself, and where he has relevant material, he can add it to the conversation as context so Claude has more than memory to work from.